**What's the dependable way to get a parseable score and explanation out of a Claude judge call?**

Use structured outputs on the Claude API: set `output_config.format` with a JSON schema describing the verdict you want back. Prefer that over a prompt telling the judge to "respond with only JSON". Free-text JSON fails often enough to matter, and the usual culprit is an unescaped quote inside the judge's explanation.

With a schema, the parse is deterministic under one condition: the response's `stop_reason` is `end_turn`. Have your eval runner look at `stop_reason` before it relies on the verdict parsing cleanly, because the guarantee is tied to that value.